# Troubleshooting: a Claude Code self-hosted session doesn't start

This entry applies to Claude Code self-hosted environments (public beta, Team and Enterprise plans), where a runner you deploy spawns each cloud session. Two configuration choices can stop a session at launch.

## Cause 1: a required settings fetch failed

Look at Claude Code's last output in the session, or at the runner's log, for this line:

```text
Your organization requires remote managed settings to load, but they could not be loaded.
```

The message confirms that the fetch of server-managed settings failed. A session is held back this way when `forceRemoteSettingsRefresh` is `true`, as set in the runner image's `managed-settings.json`. Having no server-managed settings is not the cause, because a reply from Anthropic's API saying the organization has none counts as a successful fetch.

If the affected sessions come from Claude Tag channels that an Owner routed to this environment, the key itself is the problem. Anthropic's API refuses those sessions' request for server-managed settings. Remove the key from the runners in that environment, and place the channel rules in the image's `managed-settings.json`, which those sessions still read. Sessions that need the key should move to a separate environment.

## Cause 2: a repository allows unrestricted writes

Check the repository's committed settings for a bare `"Edit"`, `"Write"` or `"NotebookEdit"` entry in `permissions.allow`. Such an entry matches regardless of path and would permit writes anywhere on the host, so the runner's write-scope confine guard flags the session. When the runner was started with `--confine-repo-settings enforce`, it refuses to spawn the session instead of logging and continuing. Remove the bare entry and commit a workspace-scoped rule such as `"Edit(/**)"`.